The QuickDesign skill's duration algorithm sets the length of each Seedance 2.0 video segment from its script. Claude counts the words in the segment, then computes:

```
raw = words / 2
tight = ceil(raw)
```

The divisor reflects a natural speaking pace of about 2 words per second; the skill notes that 2.5 words per second is faster but still natural. If `tight < 4`, the value is bumped to 4, the Seedance 2.0 lower bound. If `tight > 15`, the segment does not fit and is split into two at a sentence boundary. Otherwise `tight` is the duration.